**Turning on in-app browsing without configuration keys**

A design agency manages Claude Desktop on third-party (3P) from the Enterprise Admin Console. Its administrator, Yusuf, wants Claude to work with web pages inside the app and has started drafting JSON keys that a friend at another company uses.

He doesn't need them. Organizations managed from the Enterprise Admin Console control the built-in browser from the console instead of with configuration keys:

1. In **Organization settings** on claude.ai, open the **Capabilities** page in the **Desktop 3P** section.
2. Under **Built-in browser**, turn on the **Allow the built-in browser** switch.
3. Allow `releases.claude.com` through the firewall for the site safety check, which compares public website addresses with Anthropic's site safety list.

The switch takes effect when users restart Claude Desktop, so Yusuf asks the designers to restart the app before they try it.